A skill in Claude is a folder that contains a set of written instructions Claude can follow. Claude does not read those instructions in full all the time. It reads the complete text only when a job calls for it. A skill for planning the day, for example, is opened and followed when the user asks for a plan of the day.